A team lead at a mobile games studio notices that bugs sit unfixed even after everyone knows the cause. He asks why a correct diagnosis doesn't turn into a shipped change faster.

Sentry, the software monitoring platform, saw the same gap with Seer, its AI debugging agent. Anthropic's case study explains that even with a diagnosis and a suggested fix in hand, developers still had to context-switch into their codebase, plan the implementation, write the code and open a pull request. That handoff from diagnosis to resolution was where time and momentum were lost.

“Turns out telling developers what’s wrong with their code isn’t enough: they want you to fix it too,” said Indragie Karunaratne, Sentry's Senior Director of Engineering, AI/ML. Sentry therefore extended Seer to automated fixing, passing its root cause analysis to a Claude agent on Claude Managed Agents that writes the fix and opens a pull request.